`IMeetingAICompanionQueryHelper` is the Zoom Meeting SDK for Windows interface for AI Query, a Zoom AI Companion feature that lets users ask questions about meeting content and get AI-generated answers. An app obtains it by calling `GetMeetingAICompanionQueryHelper()` on the `IMeetingAICompanionController`. In the example from the Zoom plugin in Anthropic's knowledge-work-plugins repository, the controller pointer is named `aiCtrl`:

```cpp
IMeetingAICompanionController* aiCtrl = meetingService->GetMeetingAICompanionController();
if (!aiCtrl) return;

IMeetingAICompanionQueryHelper* queryHelper = 
    aiCtrl->GetMeetingAICompanionQueryHelper();
if (!queryHelper) return;
```